Without a connected analytics platform, a review contains no self-computed volatility, stress, scenario or risk-driver numbers. Assumed sensitivities, asset-class rules of thumb and the holdings themselves are all ruled out as a basis, and so is a substitute table. The missing figures are not labelled "pending" either, because the step simply does not run. One exception exists: a figure returned by another connected system can be quoted with attribution and its reference. These instructions to Claude govern Step 2b of the portfolio-rebalance-review skill in Anthropic's Claude for Financial Advisors plugin.